**Am I right that a browser can stop audio from playing on its own in a Zoom Video SDK web app, and that I need code for that case?**

You are. The event-handling guide for the Zoom Video SDK for Web, found in the partner-built Zoom plugin in Anthropic's knowledge-work-plugins repository, says applications should handle `auto-play-audio-failed` because the browser may block audio autoplay. The SDK client fires this Audio-category event when that block has happened. The guide's sample handler only logs a message, and the message's wording points to showing a button that enables audio.

```javascript
client.on('auto-play-audio-failed', () => {
  console.log('Auto-play blocked - show enable audio button');
});
```